The person who schedules the factory floor at a bicycle maker suspects that several jobs will not finish on time, but cannot yet tell which ones or what is holding them back.

Infor Industry AI for Claude, a Claude marketplace plugin, includes `m3-production-planner` for this work. The listing says the component runs the production planner's work in Infor M3 and identifies which manufacturing orders (MOs) are at risk and why. It names four kinds of cause: material, semi-finished goods, competing MOs and capacity.

The component also gives options to fix each at-risk order, so the scheduler gets the endangered MO, the reason for the risk and possible remedies. According to the listing, the plugin works on live M3 data and every change sits behind an explicit yes. Using it requires the M3 connector (M3 BE MCP).